The "Fast Decision Tree" in the Zoom plugin's WebSockets runbook maps three symptoms to their causes. A connection that is refused or closed points to an invalid token, a wrong URL or a subscription config issue. A connection that is up but receives no events points to wrong event selection or no triggering activity. Event storms or duplicates point to missing dedupe or idempotency logic. The Zoom plugin is a partner-built Claude plugin in the anthropics/knowledge-work-plugins GitHub repository.